**The `mcp_server_managed_auth_updated` activity**

`mcp_server_managed_auth_updated` is the type of the `McpServerManagedAuthUpdated` object in the Claude Compliance API activity feed (`GET /v1/compliance/activities`). It records that an MCP server's enterprise managed authorization settings, also called auto-connect, were set, changed or cleared. The activity is not limited to standalone changes: it also covers settings supplied while the server was being added or edited. Two string fields, `mcp_server_id` and `mcp_server_name`, identify the MCP server concerned.